The Zapier MCP server was the connection Zapier primarily used with Claude Cowork, according to Joe Stych, the company's Head of Product Marketing. He explained in Anthropic's customer Q&A that Zapier can connect to Slack, Glean, Drive and Jira, along with thousands of other tools integrated into Zapier. As a result, he said, the Zapier MCP served as a single tool through which the team could pass through to those other services.